David Eckstein, Chief Financial Officer of Legora, described his company's use of Salesforce in Claude, Anthropic's plugin for sellers. In Anthropic's announcement he said: "With Salesforce in Claude, our sellers turn live data into meeting briefings in seconds instead of hours. As our sales team grows, every new rep starts with a full picture of the law firms we serve."